# Graders in Prompt Evaluation

Claude Academy's course on Claude with Google Cloud's Vertex AI builds prompt evaluation around the grader. A grader receives the output that a model produced and hands back measurable feedback, which serves as an objective signal of how good that output is. The feedback is typically a number between 1 and 10, with 1 standing for poor quality and 10 for high quality.

Three main kinds of grader exist, and they differ in who or what does the judging.

**Code graders** evaluate output programmatically with custom code. Any check that can be written as a program qualifies. Common ones measure output length, confirm that certain words are present or absent, validate the syntax of JSON, Python or regex, and compute readability scores so that the text lands at an appropriate reading level.

**Model graders** hand the judgment to another AI model through an additional API call. That arrangement is very flexible, and it suits qualities such as overall response quality, how well instructions were followed, completeness, helpfulness and safety. A model grader is often the easiest of the three to implement.

**Human graders** are people who review and score outputs by hand. They are the most flexible option, since a person can judge a response against any criterion imaginable. The drawback is significant: the work is time-consuming and tedious.

Scoring one output at a time is not the only mode of use. Both model graders and human graders can also be given two versions of an output and asked to compare them.